The upgrade test for self-hosted Claude Managed Agents, on Kubernetes or Docker Compose, is a new session in which you ask the agent to run a command. A command that runs clears your clients to send messages again, after which you finish changes that had to wait, such as replacing exposed secrets. A release that doesn't start, or a command that doesn't run, calls for troubleshooting. Roll back only when you can't fix the cause.